**Get Review Notice (Claude API, beta Compliance)**

Get Review Notice is an endpoint in the beta Compliance review notices part of the Claude API. It reads one review notice, which is a message that Anthropic sends to an organization about its review cases or about the organization as a whole. The method is GET, and the path ends with the ID of the notice:

```
GET /v1/compliance/review/notices/{notice_id}
```

An Admin API key with the `read:compliance_review_cases` scope can call it, and a successful call returns a `BetaComplianceReviewNotice` object.